**Which tools come with alphaXiv for Claude? Six of them, right?**

Yes, six. The alphaXiv listing in the Claude marketplace, which offers fast search and full-text access over arXiv pre-prints, names these tools:

- `answer_pdf_queries`
- `get_paper_content`
- `read_files_from_github`
- `embedding_similarity_search`
- `full_text_papers_search`
- `agentic_paper_retrieval`

They appear in that order under the "Tools" heading at claude.com/marketplace/plugins/alphaxiv. The listing characterizes alphaXiv's offering as fast retrieval tools, covering both keyword and embedding search, across the millions of papers in the arXiv corpus.